With thinking turned off on the Claude Messages API, nothing precedes the real output: Claude begins its answer, or its first tool call, right away, and the response carries no reasoning blocks. The effort setting is not cancelled by this. It continues to govern the text that Claude writes and the tool calls that it makes. Models that support the option include Claude Haiku 5.5 and Claude Sonnet 5.5.